**`ControlMaster` with `ControlPath` in Claude Desktop SSH sessions**

`ControlMaster` with `ControlPath` sets up a shared `ssh` connection. On macOS or Linux, a Claude Desktop terminal or `!` command that joins the user's shared connection keeps whatever that connection forwards. Ending the forwarding takes two steps. First, in the SSH config on the user's computer, remove the settings that turn forwarding on for that connection's host. Then run:

```bash
ssh -O exit <host>
```

This command closes the shared connection along with everything that uses it.